**Questions and Answers About ProfAI, Section's AI Coach**

*What is ProfAI?*
ProfAI is an AI-powered coach from Section, an AI workforce transformation company. It runs on Claude and delivers personalized, contextual learning at scale. Anthropic's customer case study described it as new and said that Section was launching it through its partnership with Anthropic.

*What does Section say the coach accomplishes?*
Taylor Malmsheimer, Section's COO, likened it to individual tutoring: "With AI, we've been able to recreate the value of a personal, 1-on-1 tutor for every single student."

*Is ProfAI the only place where Claude appears in Section's services?*
No. Powering ProfAI is one of three uses. Section also relies on Claude to inform and develop its AI upskilling programs, which train people to work with AI, and to advise clients on AI transformation.

*What need does Section see for AI training?*
Malmsheimer said that AI is "crashing into the workforce, but the workforce isn't ready." Section's own data, which Malmsheimer cited, put the share of AI-proficient workers at less than 10%.

*How fast was Section's training business growing?*
According to Malmsheimer, the company would multiply the number of employees it upskilled that year by 8X while spending less on delivery and administration costs than in the previous year. That remark described results in Section's business model as a whole, and it was not a figure for ProfAI specifically.